**Errors after selecting "Connect" in Claude for M365**

"Connect" starts a user's sign-in to a connector's MCP server in the Claude for M365 add-in, and it opens a card. If the attempt ends in an error, that card displays it and the connector list does not. To diagnose the failure on a third-party platform deployment, compare the MCP server with the add-in's OAuth sign-in requirements, and compare the server's authorization server with the CORS requirements for connectors.